# Design note: a Plugin status dashboard across child organizations

**Goal.** Show the scan and installation state of selected Plugins in each child organization of a Claude Enterprise parent, using Get Plugin (`GET /v1/organizations/plugins/{plugin_id}`) from the Claude Plugins API. Claude Platform (Claude Console) organizations and organizations with HIPAA readiness enabled are out of scope, since the API is unavailable to them.

**Addressing children.** The service holds one `read:org_audit` key created for all of the parent's linked organizations. A `read:compliance_org_data` key created the same way would also qualify, while the Compliance API is enabled. With such a key, `organization_id` makes the call read a child rather than the organization the key was created in. Children are stored by UUID or `org_`-prefixed ID, the two accepted forms.

**Columns.** Field names and sample values follow Anthropic's example response:

- `content_scan.status`, for example `completed`
- `content_scan.assessment`, for example `warn`
- `content_scan.reason`, for example `credential_exposure`
- `reach`, for example `contained`
- `organization_installation_preference`, for example `auto_install`
- `organization_installation_preference_inherited`, a boolean

**Request volume.** Spreading calls over many children does not multiply capacity. The limit is 300 requests per minute, charged to the key's creating organization, or to the parent when the key has no organization of its own. Validation requests and every other Plugins API `GET` share it, so the refresh scheduler uses one global queue and stays below 300.

**Error handling.** A 400 caused by an `organization_id` in neither accepted form is treated as a configuration bug. A 404 is shown as "unavailable" for review, because it is returned both for an organization that is not a child of the key's parent and for one where the Plugins API is not available.